**"Multi-agent teams under latency pressure and budgets" (Claude Cookbook)**

"Multi-agent teams under latency pressure and budgets" is a Claude Cookbook recipe, published September 18, 2026, that supplies Python starter code for an agent team. A lead agent spawns helper agents, and the helpers work on parts of the task in parallel. The recipe, which defaults to `claude-fable-5-1`, starts from one problem: left to itself, such a team optimizes for thoroughness over speed. The cause is missing information, since no agent's context says how long the person asking has waited or how long they are willing to wait.